**Trimming a long cost tail**

When an agent usually succeeds but some runs are very expensive, the tail matters. Claude Fable 5 alone, on 10 BrowseComp browsing problems, cost $33 USD per run at the 90th percentile, $84 at worst and $11.99 on average. Delegating brought those to $12, $42 and $6.45, within a measurement band of about 20%. The setup was the Claude Platform's orchestrator strategy: Claude Fable 5 handing work to one Claude Sonnet 5 worker. Anthropic selected problems that both setups had solved before, and the delegated numbers come from the selection runs themselves.